**`/deleted` and `/updated` endpoints for Salesforce sObjects**

`GET /sobjects/{type}/deleted` returns the IDs of records of a given type that were deleted in a time window, and `GET /sobjects/{type}/updated` returns the IDs of those updated in a window. Both take the same two parameters, `start` and `end`. The API reference in the `salesforce-api` skill of Anthropic's claude-tag-plugins repository gives three conditions for them: the values are in ISO-8601 format, they are at most 30 days apart, and they are at most 30 days old.

```
GET /sobjects/{type}/deleted    params: start, end
GET /sobjects/{type}/updated    params: start, end
```